**Our approval MCP server is healthy but slow to boot. Will Claude Code wait for it when I use `--permission-prompt-tool`, or do I need my own sleep?**

Claude Code waits, up to a limit. Before the first prompt, it gives the server behind `--permission-prompt-tool` up to the per-server connection timeout of 30 seconds, which `MCP_TIMEOUT` sets. If your server needs longer than 30 seconds to start, raise `MCP_TIMEOUT`. A server that never connects leaves its tool unavailable, and the non-interactive run exits with `MCP tool ... (passed via --permission-prompt-tool) not found`.

Check your version as well. Before Claude Code v2.1.206, startup didn't wait for the server to finish connecting, so a slow-starting but healthy server produced that same error.